Does a sheet-music transposing service need to build something to execute its agent's shell commands? Its developer has just installed a self-hosted Claude Managed Agents server and isn't sure what came with it.

Workers are the processes that run an agent's built-in tools, such as `bash`, for an environment. The quickstart stack creates an environment named `compose-sandbox` and runs its workers. The Helm charts for Kubernetes do the same with one named `default`. If those workers suffice, he has no worker setup to do, and `ant beta:environments list` prints the environment ID to use.

Should he later want workers of his own, they run as they do for self-hosted sandboxes, with the same `ant beta:worker` commands or SDK workers. One pattern is excluded: workers triggered by webhooks, because the self-hosted server sends no webhooks.